**Q: A new hire finished a Claude Academy course last week, well after joining us, so I figured it would be in our Org report. It isn't. Why?**

The finish date doesn't determine which organization's report lists a course. What counts is where the course was first added to the learner's Academy history. If your hire first added it in another organization, it stays out of your Org reports even though they completed it as your member. If they first added it on a personal Claude account, it shows up only after they move it to your organization, which they can do when the personal account has the same email address as their company sign-in. A moved course retains its original dates.